Errors from the OpenAI SDK compatibility layer, Anthropic's feature for reaching the Claude API with an official OpenAI SDK, use formats that are consistent with the OpenAI API. The detailed messages inside those errors are a separate matter, since they are not equivalent to OpenAI's. Anthropic therefore limits their use to two purposes: logging and debugging.